**Q: I lead a small remote team and I'm new to this. Who is the Geekbot integration for Claude meant for, and what sort of thing would I type?**

Team leads and remote teams are both among the audiences that Geekbot names in its Claude marketplace listing, together with engineering managers and people/HR managers. Geekbot is an assistant for Slack and Microsoft Teams that automates standups, check-ins, polls and surveys. The listing gives four sample requests: "Collect team blockers", "Monitor employee engagement", "Run a pulse survey" and "Submit my daily update". It adds "and more", so these are examples, not the full set. Using Geekbot with Claude requires a Geekbot paid plan.